A recipe app routes quick pantry questions to `claude-haiku-5-5` and week-long meal planning to `claude-opus-5-6`. Both paths call an ingredient-price tool dozens of times, and the developer has been deleting outdated prices from the history by hand. Could one built-in mechanism cover both models?

Context editing on Claude Platform can. It selectively clears content from a growing conversation, on the server, before the prompt reaches Claude. It is used through the Messages API and is available there for all models, so the Haiku and Opus paths need no separate solutions. For stale tool output, the strategy is `clear_tool_uses_20250919`.

Its status is the same everywhere too: beta on every model, with no model where it has left beta. Requests go to `/v1/messages` with `context_management` and carry the beta header `context-management-2025-06-27`.